The citation rules of the asset-comps synthesis phase, in the `anthropics/life-sciences` repository, call for inline markdown links in this form:

```markdown
[claim text](source_url)
```

The `source_url` value is pulled directly from the research findings, and URLs are never to be fabricated. Key claims are linked, including efficacy numbers, safety warnings and approval dates. Licensed data is handled another way: it is cited by number in the map's Sources list, and the text states that the figure is licensed data.